The clinical-trial-protocol skill in Anthropic's anthropics/life-sciences repository tells Claude how to justify a protocol's sample size. The assumptions are tied to similar trials, each cited with its NCT number, and the software used is named, for example nQuery, PASS, R or SAS PROC POWER. The skill also supplies this disclaimer: "Sample size calculations are preliminary and subject to biostatistician review and validation prior to study initiation. Final sample size may be adjusted based on updated assumptions or regulatory feedback."